**Q: I came across a plugin called Sales Pipeline for GoHighLevel. What does it do?**

Sales Pipeline for GoHighLevel is a MakeBox plugin listed in the Claude plugin marketplace on claude.com. Its listing describes four main jobs, all centered on GoHighLevel deals. The plugin shows your deals on a board, finds the ones that are stuck, and gives the next step for each deal. It can also move, update or close deals, and it does so after you approve the exact change. The listing page has an "Add to Claude" button and names the connector and skills that come with the plugin.